**Q: If the verifier agent throws together its own script to exercise a fix, that means the Claude Security plugin marks the patch as `"untested": false`, right?**

It does not. In `patches.json`, the fix record of the Claude Security plugin for Claude Code, `untested` is `true` when no test in the project's own suite exercises the patched code. An ad-hoc harness written by the verifier does not count as such a test. A fix checked only through the verifier's improvised harness, with no coverage in the project's suite, is therefore recorded as `"untested": true`. The field is required on every unit with status `patch_written`, and its value must be true or false.